**Q: Options for scoring prompt outputs?**

Claude Academy's course on Claude with Google Cloud's Vertex AI lists three main approaches to grading, meaning turning a model's output into measurable feedback during prompt evaluation:

- **Code graders** evaluate outputs programmatically, using custom code that you write.
- **Model graders** use another AI model to assess the quality of the output.
- **Human graders** are people who manually review and score the outputs.

Model graders and human graders have one further use: they can compare two versions of an output. Whichever approach you pick, the feedback is typically a score from 1 (poor quality) to 10 (high quality).